Tropic's listing in the Claude marketplace includes four tools whose names refer to price benchmarking: `run_price_benchmark`, `list_price_benchmarks`, `get_price_benchmark` and `create_manual_benchmark_request`. They belong to a set of 14 tools that Tropic offers for Claude. Their names match the listing's main claim, that a user can benchmark software and AI pricing against $18B+ in verified technology transactions.